Exported maintenance history stands in for live tickets when the claude-for-manufacturing plugin has no live CMMS (maintenance system) connector. That export is what fills `maintenance_wo` and `cited_work_orders` on a downtime record. One side effect is possible: if the current preventive maintenance (PM) interval could not be read, `pm_adjustment_proposed` may be false. Neither point alters the downtime record contract between `breakdown-diagnosis` and `daily-production-report`, which stays the same.